**Q: I added a connector from the directory in the Claude desktop app. Now where's the separate switch that enables its in-chat app? I've been through every setting.**

There isn't one to find. An interactive connector is a connector that can display an app from its service inside a Claude conversation, and that app comes with the connector. In claude.ai or the Claude desktop app, you add the connector from the Connectors directory, and no extra feature needs turning on afterward.

To see the app, select **+** in the message box, confirm that the connector's own toggle under **Connectors** or **Plugins** is on, and ask Claude for something the connector can show. With a task tracker, for instance, you could ask "Show my open tasks".